Anthropic's guide "Zero Trust for AI agents" shows how to apply Zero Trust to agentic deployments, meaning deployments of AI agents, while addressing current threat vectors. The guide reflects Anthropic's current thinking on agent security architecture. Anthropic offers it as a framework for readers to use in their own evaluation, and states that it is not legal, compliance, or security assurance for any particular environment.